Yuki tests a Zoom app that adds a logo over the user's video. On her own laptop the overlay starts, but on a colleague's machine the call that should start it doesn't report success. The code is identical on both.

One documented cause is a pending download. The Layers API reference in the partner-built Zoom plugin lists this constraint for the Zoom Apps SDK: if the `aomhost` package needs to be downloaded, `runRenderingContext` returns non-success. That method starts a Layers rendering mode, as in her camera overlay:

```javascript
await zoomSdk.runRenderingContext({ view: 'camera' });
```

The app therefore can't assume that the mode is running just because the call was made. Yuki looks at the returned result and treats a needed `aomhost` download as a possible explanation. She can also call `zoomSdk.getRunningContext()`, whose `runningContext` value is `inCamera` when the app runs as a virtual camera.